In Claude Code versions before v2.1.236, one tool's commands could avoid the auto mode classifier entirely: an allow rule matching the whole tool stayed active and approved them unreviewed. Since those commands run through the shell, such a rule belongs with the broad rules that grant arbitrary code execution. From v2.1.236, Claude Code sets it aside on entering auto mode. The tool is `Monitor`.